"Causes found" is a table with a mandatory header row in the report that concludes a preserved-thinking migration on the Claude API. Each row is one kind of history edit that invalidates `thinking` blocks on models such as Claude Fable 5.1. The seven columns, in order:

```
Pattern | Site (file:line) | Traffic class | Deliberate? | Conversations affected | First-break turn | Reasoning lost (turns)
```

Its caption reads "ranked by reasoning lost", so the ordering follows the turns of reasoning that each cause costs.